**Message Batches API support for the MCP connector**

The Message Batches API accepts requests containing `mcp_servers`, the parameter through which Claude's MCP connector (beta) reaches remote Model Context Protocol servers without a separate MCP client. Pricing for the resulting MCP tool calls matches that of MCP tool calls in regular Messages API requests. One condition applies: if an organization admin has switched off **Allow access to the MCP connector**, every batched request carrying `mcp_servers` ends with an `errored` result.